An IT monitoring chatbot renders Claude's answers with source links, and it crashes on fragments such as a heading. Its renderer expects references on every piece of the reply.

When the Claude Messages API cites `search_result` blocks (your own content, sent with `citations.enabled` set to `true`), the response has several `text` blocks. Those drawing on a result carry a `citations` array of `search_result_location` objects with its `source` and `title`. Connecting text can lack the `citations` field:

```json
[
  {"type": "text", "text": "**What it does:** "},
  {
    "type": "text",
    "text": "Acme Dashboard is a monitoring tool.",
    "citations": [{
      "type": "search_result_location",
      "cited_text": "Acme Dashboard is a monitoring tool.",
      "source": "https://docs.company.com/overview",
      "title": "Product Overview",
      "search_result_index": 0,
      "start_block_index": 0,
      "end_block_index": 1
    }]
  }
]
```

The renderer should print all blocks in order and attach links only where citations exist.